An analyst covering a heavily indebted company wants an exhibit showing when its borrowings come due, but she finds nothing like it among the 25 charts she is required to make.

It sits on the optional list in Task 4 of the initiating-coverage skill, from Anthropic's financial-services repository, as chart_26 Debt Maturity Schedule. That list has ten charts. The other nine are chart_19 Customer Acquisition Trends, chart_20 Unit Economics Evolution, chart_21 Product Roadmap Timeline, chart_22 Geographic Expansion Map, chart_23 R&D Investment Trends, chart_24 Sales & Marketing Efficiency, chart_25 Working Capital Trends, chart_27 Ownership Structure and chart_35 Analyst Price Target Distribution. Step 4B lets between 1 and 10 of them be added for greater visual density.